**We already have an AI policy. I assume policy-starter builds on it instead of starting from scratch?**

Correct, provided the policy is reflected in your practice profile, the CLAUDE.md file in which the ai-governance-legal plugin keeps your team's context. The policy-starter skill, from Anthropic's claude-for-legal repository, checks the `## AI policy commitments` section, which records what a prior or current policy already says.

When that section is populated, the skill treats the job as an update: the existing policy is the base and Claude proposes changes to it. When the section is empty, the skill produces a first-cut draft.